`tunnel.client.extraEnv` passes `HTTPS_PROXY` to the tunnel client of a Claude Enterprise MCP tunnel, and `setup.extraEnv` does the same for the setup component. On a network with a forward proxy, merge both into the Helm `values.yaml`, reusing keys that exist already, such as `tunnel`. The address must stay free of credentials, because it's stored in the pod spec and the Helm history. If the forward proxy requires credentials, prefer a rule that admits the stack without them.

```yaml
setup:
  extraEnv:
    - {name: HTTPS_PROXY, value: "http://proxy.example.corp:3128"}
tunnel:
  client:
    extraEnv:
      - {name: HTTPS_PROXY, value: "http://proxy.example.corp:3128"}
```